**Q: My personal Claude account is moving into my company's organization. Are there account changes like this where purchased usage credits do come back to me?**

Yes. Although usage credit purchases are generally non-refundable, credits that you bought directly from Anthropic are refunded in four situations:

- You upgrade to a Claude Team plan in place.
- You move your personal account to an organization, for example with Bring what you can.
- You close the account with Start fresh.
- The account closes at a domain claim deadline.

Your move falls under the second case, provided you purchased the credits directly from Anthropic. Only the unused balance counts, because credits you have already spent are never refunded.